To work out why Claude's tool calls misfire on a finance template, Bea has been asking colleagues to paste their prompts and results into a shared document. She is the developer who supports Claude for M365 at her company and wants those details to arrive automatically.

A custom OpenTelemetry collector does this. It is a telemetry endpoint that her organization configures, and it can be set in the claude.ai admin console, in the add-in's manifest, in Entra ID claims, or by the organization's bootstrap endpoint. A collector set in any of those four ways receives prompt content and tool inputs and outputs.

That content arrives because this path skips, by design, the allowlist filter that strips conversation text and document contents from traces and logs sent to Anthropic. A collector named in an administrator-managed settings document differs: it receives only the content kinds that document selects.